An application built on the Zoom Video SDK for Windows needs the SDK's DLLs in its output directory. They can be put there by hand, by copying all DLLs out of `SDK\bin\`, or by adding the command `xcopy /Y /D "$(SolutionDir)SDK\bin\*.*" "$(OutDir)"` as a Post-Build Event. Either approach, per the Build Errors Guide in the Zoom plugin, resolves the error that reads "The code execution cannot proceed because sdk.dll was not found."